A developer built a network-testing agent and finds one morning that it was frozen without any person acting. She created the agent but isn't an administrator, and she can find no control named "unpause" in the server's console.

This is an automatic pause, set by risk detection on a self-hosted Claude Managed Agents server. Only an administrator can lift it, so being the agent's creator isn't enough and she needs to ask one.

The administrator should look for **Resume**, which is the console's name for unpausing. The HTTP equivalent is a `POST` to `$ANTHROPIC_BASE_URL/v1/agents/{agent_id}/unpause`, and the server API key counts as an administrator. Lifting the pause may not last: the next risk detection check can pause the agent again, so she should look at the agent's status afterward.